Sofia is about to share a Claude Code plugin with coworkers and notices that its event configuration points to a script through a path in her own home folder. She wonders how to refer to the file properly.

The configuration defines hooks, which are automations that run on Claude Code events. Step five of the implementation workflow in the hook-development skill, part of Anthropic's plugin-dev toolkit, says to use `${CLAUDE_PLUGIN_ROOT}` for all file references. The skill gives portability as the reason and lists hardcoded paths among the things to avoid. A command hook, which executes a bash command, then looks like this:

```json
{
  "type": "command",
  "command": "bash ${CLAUDE_PLUGIN_ROOT}/scripts/validate.sh",
  "timeout": 60
}
```

Sofia rewrites every file reference in `hooks/hooks.json` this way, not only the one she spotted.